Sequential orchestration, where agents work along a predetermined path, suits four scenarios listed in Anthropic's "Building Effective AI Agents" guide. They are multi-stage processes with clear linear dependencies, data transformation pipelines where each stage adds value that the next depends on, stages that can't be parallelized, and progressive refinement such as draft-review-polish. One example in the guide is generating marketing copy and then translating it into different languages. Another is writing a document outline, validating it against specific criteria and then writing the full document from the approved outline.